**Knowing when you have reached the last agent version**

*Question:* I'm writing a loop that collects every version of a Managed Agents agent on Amazon Bedrock. What tells the loop to stop?

*Answer:* Check `next_page` in each response. List Agent Versions on Amazon Bedrock (beta, `GET /anthropic/v1/agents/{agent_id}/versions`) returns `next_page` as an opaque cursor for the next page of results. When present as a string, it matches the pattern `^page_[A-Za-z0-9_-]+$`: the prefix `page_` followed by letters, digits, underscores or hyphens. When there are no more results, the field is either null or omitted entirely. Your stop condition has to handle both cases, because code that tests only for null can miss a response in which the key is absent. While a cursor is present, send it in the `page` query parameter.